A small internal team delivering work entirely through Claude existed at one company as of May 1, 2026, when Anthropic described how it came about. A project manager there had built his own app, Respiro, then started committing code releases and shipping features at work and passed his Claude folder and workflows to the engineers. He observed some friction, since certain engineers struggled to give up complete control of each line of code. The company was Mythical Games, and the project manager was Kostiantyn Vlasenko.